A startup selling automated framework migrations wants the last few points of success rate. Its agent uses Claude Opus 5.5 at `high` effort, and the founder asks whether turning the dial up one more notch is worth paying for.

The next step up in Anthropic's measurements is `xhigh`. Effort on Claude Platform trades cost for intelligence, and this step was expensive. On Anthropic's subset of SWE-bench Pro, a benchmark of long-horizon software engineering tasks, Claude Opus 5.5 at `xhigh` scored about 1.4 points higher than at `high` for 2.5 times the cost of `high`. The `xhigh` figure comes from one run, while `high` averages two.

The founder can weigh what 1.4 points of extra success would earn against a cost per task multiplied by 2.5. Running both settings on a batch of the startup's own migrations would confirm whether the gap carries over.